Some ideas involve motion or interacting parts that words struggle to convey, like the trade-off between a planet's speed and its distance from the sun. In a chat about such a concept, Claude can draw what it is explaining right inside its reply, producing a chart, a diagram or something the person can interact with. The result is made for that one question and blends into the surrounding text. This is Claude's inline visual.